# Design note: roles and views in the Claude for Government web portal

The Claude for Government web portal is a browser destination, reached at an agency's Claude for Government address followed by `/gateway`. It is separate from the place where people work with Claude, which is a Claude app such as Claude Desktop. This note concerns two areas inside the web portal: the Account portal, which holds a person's own account pages, and the administrative area. A person's role decides which area they see and how they move between the two.

## Regular users

Someone without an administrative role has a single view. Signing in takes them straight to the Account portal, and no other part of the web portal is visible to them.

## Organization owners

An owner starts on the other side. Signing in opens the organization admin area. The owner's personal pages remain one link away: **Switch to user view**, in the page footer, is available at any time.

## The return path

From the Account portal, the way back is also in the footer. A link labeled **Switch to admin view** leads to the administrative area, and it appears for organization owners and for tenant administrators.

## Consequence for instructions

Directions written for all staff have to account for the different landing pages. After signing in at the `/gateway` address, a regular user is already on the account pages, whereas an organization owner needs the extra step of selecting **Switch to user view**.